A two-person team is building a bug-triage bot on the Claude API. They write it on their laptops, and an automated pipeline runs its tests on every commit. One of them suggests using a single authentication method everywhere.

The recommended method differs by environment. On a developer's own machine, the recommended option is signing in with the `ant` command-line tool:

```bash
ant auth login
```

An API key is the alternative for local work. It goes in the `ANTHROPIC_API_KEY` environment variable.

The test pipeline is a separate case. Code that runs in CI, or on a server with an identity provider, should be set up with Workload Identity Federation instead. The team therefore signs in through the CLI for daily development and configures Workload Identity Federation for the CI job.